Overlap between TRES Finance rollup rules, meaning that several rules match some of the same sub-transactions, is not a blocking problem according to the tres-rollup-review skill in the TRES Finance plugin for Claude Code. The reason lies in the engine's processing order: it handles rules one by one, sorted by id (the primary key). A sub-transaction that matches multiple rules is therefore always claimed by the same rule, consistently.